Turning stateless user feedback into a loop that improves AI agents over time is the subject of a case study that Michael Segner published on claude.com on August 26, 2026. The company behind the approach makes an AI-powered terminal and agentic development environment on top of the Claude Platform, and it built the loop with an Agent Skills-based framework. That company is Warp, and the piece is titled "How Warp builds self-improving agents on Claude."